**Delivering call themes before planning**

Customer call themes help most when they land ahead of planning rather than after it. Claude Cowork can check weekly for a new quarter folder and, once one appears, run the `/call-summary` skill on the prior quarter's transcripts:

```
/schedule Every Monday at 9am, if a new quarter folder exists under Calls, run /call-summary on the previous quarter's folder and write the themes brief there. Include a section on what's new versus last quarter.
```

Such recurring tasks are created through Scheduled in the Cowork sidebar or with the `/schedule` command.